**Q: We're making a Claude plugin purely for our own employees, with no public listing. Is that a different kind of build, and how does it get to people without the directory?**

The design decisions are identical to those for a public Claude plugin. You still work out whether you need an MCP connector so Claude can reach your product or data, skills to teach it your workflows, and optional commands, agents, or interactive UI. Only distribution changes. For an internal build, you skip the Claude directory and deliver the result to your organization as a custom connector and an organization plugin.